Kwame runs a small design studio and is coding a Zoom Team Chat bot for signing off drafts. Each message has an accept button and a decline button, and he is unsure which piece of the click data to branch on.

For the button-click event, `interactive_message_actions`, the field to check is `actionItem.value`, because it holds the value the developer defined for that button. The example handler in the partner-built Zoom plugin, in Anthropic's knowledge-work-plugins repository, switches on it, sends a chatbot reply for each known case, logs unknown actions in a default case, and returns status 200.

```javascript
switch (actionItem.value) {
  case 'approve':
    await sendChatbotMessage(toJid, accountId, {
      body: [{ type: 'message', text: '✅ Approved!' }]
    });
    break;
  
  case 'reject':
    await sendChatbotMessage(toJid, accountId, {
      body: [{ type: 'message', text: '❌ Rejected' }]
    });
    break;
  
  default:
    console.log('Unknown action:', actionItem.value);
}

return res.status(200).json({ success: true });
```